Users of an interactive-fiction app chat with a ship's captain character, and some stories run for hundreds of turns. The developer wants the captain's replies from Claude, plus a way to learn how big a conversation has grown before paying to send it.

Two Claude API endpoints divide this work:

```http
POST /v1/messages
POST /v1/messages/count_tokens
```

The first is the Messages API, which sends messages to Claude for conversational interactions. Each exchange with the captain goes through it.

The second is the Token Counting API. It counts the tokens in a message before the message is sent, which helps with managing costs and rate limits. The app can count a long story first, compare the number with a ceiling of the developer's choosing, trim older turns if needed, and then call `POST /v1/messages` for the captain's next line.